**Q: A coworker told me the Rootly connector for Claude has tools for alert routing, on top of plain alert creation. Is that true?**

Your coworker is right. The Rootly MCP server, which links AI agents to the Rootly incident management platform, has two routing tools on its Claude marketplace listing: `create_alert_route` and `create_alert_routing_rule`. The alert-related tools listed there include these eight:

- `attach_alert`
- `create_alert`
- `create_alert_event`
- `create_alert_group`
- `create_alert_route`
- `create_alert_routing_rule`
- `create_alert_urgency`
- `create_alerts_source`

Watch the spelling of the last name. It uses the plural "alerts," as in `create_alerts_source`, while the other seven use the singular "alert."